**I ran `/login` with my claude.ai account a while back, so my connectors should always load in Claude Code, right?**

A past `/login` isn't enough. Claude Code fetches claude.ai connectors (MCP servers added in claude.ai) only when the active authentication method is a claude.ai subscription login. They don't load when:

* `ANTHROPIC_API_KEY`, `ANTHROPIC_AUTH_TOKEN`, or `apiKeyHelper` is active
* a third-party provider such as Amazon Bedrock or Google Cloud's Agent Platform is active
* the credential comes from `ANTHROPIC_PROFILE`, the federation variables, or an active Anthropic profile
* `CLAUDE_CODE_OAUTH_TOKEN` holds a token from `claude setup-token`

Running `/status` shows which method is in use.